An IT manager at a large institution worries that once an AI coding tool reaches many people, she will have no way to cap what each person spends. She wants to know whether another organization hit the same gap and what came of raising it.

Syracuse University did, according to Jeff Rubin, its Chief Digital Officer, speaking in a Q&A with Anthropic. His team told Anthropic it needed help with Claude Code quotas at enterprise scale, because at that time there was no way to set individual spending limits. Rubin said the university was in a beta program, an early test release, within a week, and that it implemented the program immediately. He offered the episode as his example of the difference between being viewed as a partner and being viewed as a customer.